When a request names an unknown tool, or a server error occurs, a Model Context Protocol (MCP) server answers with a standard JSON-RPC error under the error-handling text proposed in SEP-1303 (2025-08-05, Final). That text gives tools two mechanisms for reporting errors and calls this one Protocol Errors; the other is Tool Execution Errors. Later changes to MCP are recorded in the current specification and its changelog, not in the proposal.